**Why new settings stay out of the old release's files**

An older release of self-hosted Claude Managed Agents won't start if it's given a setting it doesn't support. During an upgrade to 0.20.0, then, release-specific edits belong only in the new release's files and are made ahead of the maintenance window, except where an individual item directs otherwise. Apply every list from the newest one back through your current release's own. These lists are the "From" changes, titled by release number.